**Q: When `/math-proof:siege` finishes, will Claude give me its own opinion on whether the math holds up?**

No. The math-proof plugin's siege skill tells Claude, as the orchestrating session, not to restate or assess the mathematics itself. Claude is told to set state.md to "phase: finished" and reply with a factual report: where proof.md is, how many rounds ran and why the loop ended (the ledger script's verdict line), and how many worker queries ran, how many were answered and how many ended partial. The report also says in one line whether the goal was ever replaced or raised. The assessment comes from the judge sub-agent, whose Status paragraph is quoted from its finalize reply.